**One folder in one chat (Claude Science file changes)**

One folder in one chat is the narrower way to let Claude Science code change files on a Linux machine connected with remote control. Tell Claude to ask for only that folder, then allow the request. The permission lasts for the rest of that chat. Inside the folder, code can change and delete files with no undo, or leave a file that later runs as you outside the sandbox. For a riskier folder, such as one that holds programs, Claude explains the risk and asks again.